During code review, Sam flagged an `.unwrap()` in a colleague's Rust tool server. It sat on the call that turns the tool's result struct into JSON, and Sam asked what should happen if that conversion fails.

The Model Context Protocol (MCP) weather server tutorial for the `rmcp` crate reports this case as an `Err`. It maps the serialization error to an `ErrorData` value built with `ErrorData::internal_error`, then propagates it with `?`:

```rust
let value = serde_json::to_value(structured).map_err(|e| {
    ErrorData::internal_error(format!("failed to serialize structured content: {e}"), None)
})?;
```

The first argument is a message that includes the underlying error, and the second is `None`. This works because the surrounding function returns `Result<CallToolResult, ErrorData>`. The tutorial treats a failed weather API request differently: that one comes back inside `Ok` as `CallToolResult::error(...)`.